**Which token authenticates batch results on Google Cloud**

The header shape for Retrieve Message Batch results on Google Cloud (Anthropic managed) matches the Claude API example, `Authorization: Bearer`, but the token has a different origin. The Claude API example uses `$ANTHROPIC_API_KEY`, whereas the Google Cloud example generates an access token when the curl command runs:

```bash
-H "Authorization: Bearer $(gcloud auth application-default print-access-token)"
```

That token comes from the command `gcloud auth application-default print-access-token`.